**Troubleshooting: a Claude in Chrome task reaches a login page**

*Symptom:* Claude in Chrome, the browser extension that lets Claude act on websites, needs to sign in before it can continue.

*If you use 1Password on macOS:* 1Password for Claude is in beta on macOS. Claude can request the login from 1Password instead of stopping at the login page. You approve every request with biometrics, and 1Password fills in the credential directly, so Claude never sees your password or one-time code.

*If a secure sign-in form appears:* Claude can show this form in Claude Desktop on the computer where Chrome is open. Confirm that it names the site you expect, then enter your password or one-time code, and the browser fills it in. Support for PINs and API keys is rolling out gradually.

*If the site asks for a one-time code:* Claude can look for it in your connected apps, such as email, and ask you to approve it.

*If no form appears:* The form and the code lookup work in chats and Claude Cowork tasks when Claude Desktop is open on macOS or Windows, so check that first. Some organizations don't have them, including those that have enabled HIPAA. The form is also unavailable on some sites. Whenever it doesn't show up, sign in on the site yourself, and don't type your password into the chat.

*If you can't use the extension or reach the site:* On Team and Enterprise plans, an admin controls whether the extension is enabled and can limit which websites Claude accesses with allowlists and blocklists. Contact your organization's admin if you can't install or use the extension.